Press "Test setup" in the Claude Console once `terraform apply` has finished for an Enterprise Frontier Safeguards (EFS) Amazon S3 bucket. The check reads the bucket's configuration and tries the IAM roles, and some of those tries are designed to be refused. It also writes, reads and deletes one small test object under `verify/` or `safeguards-data/verify/`. For transcripts, one object is written and deleted under `transcripts/test-setup/`. Later checks perform the same actions.